**My Ruby service already creates its own OpenTelemetry spans. What special linking step attaches the Claude API's span to them when I use the Anthropic SDK?**

The link comes from where you place the call. Invoke the Anthropic Ruby SDK from inside one of your own spans, for example within an `in_span` block on your application's OpenTelemetry tracer:

```ruby
tracer.in_span("summarize_issues") do
  # ... send the session event ...
end
```

A span records one traced operation, and this arrangement nests three of them. Your `summarize_issues` span is outermost, it contains the SDK span, and the SDK span contains the API span. If the work inside the block is sending a session event, as the comment suggests, the Ruby method for that is `client.beta.sessions.events.send_`.